File check coverage of member attachments (Inference hooks, beta for Claude Enterprise) includes files attached in a claude.ai chat or project, chats in the unified Claude experience, and connector attachments that are stored as files, such as images. It holds in Claude Desktop and the mobile apps too. A plain text or code file that the app reads itself is an exception, and the new version of projects isn't always checked. An upload that isn't listed as covered might never go to the organization's AI security server.